What should a participant do after a late or skipped dose, and how long can a thawed or mixed product wait before it is given? A protocol answers the first within its participant instructions on preparing and taking doses, and the second, if appropriate, as a maximum hold time, alongside any administration safety precautions. The request is made in Section 6.1.2 (Dosing and Administration) of the FDA Clinical Protocol Template, included in the clinical-trial-protocol skill of anthropics/healthcare.